**Why `cmd /c rd /s /q "C:\$name"` is denied in Claude Code**

The command looks as if it removes a folder whose name is stored in `$name`, yet Claude Code judges it to be a removal of `C:\` itself. Because drive roots count as system paths, the result by default is a denial with no prompt, in any permission mode. This happens with the PowerShell tool enabled on Claude Code v2.1.283 or later, for `rd`, `rmdir`, `del` and `erase` run through `cmd`. The cause is how the `cmd` check reads targets: any PowerShell variable coming after literal text is taken to be empty.